# The Increase Requests Resource in the Claude API

Within the organization section of the Claude API reference, spend limits have a resource called Increase Requests. It covers spend limit increase requests and offers four endpoints, which list, get, approve and deny them. Every one of the four paths begins with `/v1/organizations/spend_limit_increase_requests`.

```
GET  /v1/organizations/spend_limit_increase_requests
GET  /v1/organizations/spend_limit_increase_requests/{spend_limit_increase_request_id}
POST /v1/organizations/spend_limit_increase_requests/{spend_limit_increase_request_id}/approve
POST /v1/organizations/spend_limit_increase_requests/{spend_limit_increase_request_id}/deny
```

The two `GET` endpoints read. Sent to the bare collection path, a `GET` lists spend limit increase requests, and the order is most recent first. When a `spend_limit_increase_request_id` is added to the end of that path, the `GET` retrieves the single request with that ID.

The two `POST` endpoints act on one request. Both use the same ID-bearing path and add a final segment that names the action. The `/approve` segment approves a pending spend limit increase request, and the `/deny` segment denies a pending one. Each of the two operations is defined in terms of a request that is still pending.

Three of the four endpoints therefore need a request's ID in the path. The list endpoint is the only one that is called without `spend_limit_increase_request_id`, since it addresses the collection and not an individual request.